`PreToolUse` and `SessionStart` both appear among the items included in the Rootly plugin for Claude, an incident management plugin in the Claude plugin marketplace. The listing describes each by the moment at which it runs. `PreToolUse` runs before a tool call, and `SessionStart` runs when a session starts.